**Claude Code refuses an array of provided MCP servers**

An administrator who pastes Claude Desktop's managed MCP server configuration into Claude Code's managed settings gets a recorded notice and no loaded servers. The Desktop value is an array with its own entry shape, while Claude Code v2.1.259 and later expects an object whose keys are server names. The mix-up is possible because both products call the setting `managedMcpServers`. Copying in the opposite direction, from Claude Code to Claude Desktop, should be avoided too.